**Tests and evaluations never go on a customer's bill**

An evaluation run, a test, or a job done for a different customer never belongs on a linked customer's Claude bill. Only usage caused in the product by that customer and their users may be charged to them. No check in the Claude API enforces the distinction, which leaves it to the app owner. This rule governs Linked billing, the Claude Platform OAuth feature in beta, and app owners agree to the Linked Billing Beta Terms at the time they create the app.